Amara, a technical writer, put her changelog-formatting instructions where Claude Code can find them, at `~/.claude/skills/my-skill/SKILL.md`. When she starts `claude` and asks for a changelog, the result ignores her format.

Her instructions are a custom skill, and Claude reads the `description` field in the frontmatter of `SKILL.md` to decide when to load it. Claude Code offers two ways to test one. She can describe a task that the `description` covers and check that Claude uses the skill, or she can run it directly by typing:

```text
/my-skill
```

Amara tries the slash command and gets her format. Her plain request still doesn't trigger the skill, so Claude isn't picking it up on its own, and the fix for that is to revise the description. She rewrites it to say what the skill does and when to use it, then repeats the request.